# Worked example: a first Claude Code cloud session on an image without the GitHub CLI

A developer wants Claude Code to work on a repository in a cloud session. The installed version is 2.1.290 (October 5, 2026), which includes the changes from 2.1.288 (October 2, 2026).

**Step 1: the session will not start.** The developer has no claude.ai sign-in. The error, as improved in 2.1.290, names `claude auth login` and /login. It no longer blames API-key authentication, as the earlier message did. The developer signs in:

```
claude auth login
```

**Step 2: the first turn.** The project configures a stdio MCP (Model Context Protocol) server with `alwaysLoad: false`. Version 2.1.288 improved cloud sessions so that a new conversation's first turn no longer waits for such a server, and Claude begins without that delay.

**Step 3: GitHub data.** The image has no GitHub CLI. Version 2.1.288 added a built-in `gh api` to cloud sessions in exactly this situation, so Claude uses it. For self-hosted runners, the same release improved their built-in `gh api`: a refused gh command prints its `gh api` equivalent, and `--paginate` follows every page of a repository's lists.

**Step 4: a long background command.** Claude starts a lengthy build in the background. A cloud session counts as unattended, along with `-p`, Agent SDK and CI sessions, and 2.1.288 restricted the background command time limit to those sessions. The limit applies here. Had the developer run the same command in a terminal, desktop app or VS Code session, it would have had no limit.